**A scheduled task that lost its project**

If a scheduled task in the Claude tab still exists but has no project, and importing a new export didn't reconnect it, its project may have been deleted along with an earlier import. In Claude Desktop on third-party (3P), that deletion spares the scheduled tasks themselves and other imported data, including memory outside any project, but it ends the task's link to the removed project. The action responsible is **Remove**, under **Import history** in **Settings > Import & export**.